Word reaches a mining company's developer that one Anthropic form bundles several approvals. He maintains an internal geology-report summarizer on Claude Platform and writes all three benefits into the project notes without checking how his organization is set up.

The form is the Enterprise Frontier Safeguards (EFS) application, and EFS is in beta. On Claude Platform, it also covers Enterprise Data Controls, so no second application is needed for those.

The third item is conditional. The application covers a data retention exemption for Covered Models, the models that require data retention, only for an organization that already has Legacy zero data retention (Legacy ZDR). The exemption lets such an organization use supported Covered Models under Legacy ZDR, and it doesn't turn Legacy ZDR on. His organization turns out not to have Legacy ZDR, so his notes should list EFS and Enterprise Data Controls only.